# How to update a Claude Platform user profile with the Python SDK

A user profile on Claude Platform describes one of your end customers. Update it when that customer's details or account status change, for example after a company rebrands or after you suspend an account. You need the profile's `uprof_` ID, which you stored when you created it, and credentials for the organization that created it. Use the ones that you created the profile with.

The endpoint is `POST /v1/user_profiles/{id}`. It changes only the fields that you send, and each field follows its own rule:

| Field | What an update does |
| --- | --- |
| `name` | Replaces the stored value. |
| `access_type` | Replaces the stored value. |
| `external_user_details` | Each field sent replaces its stored value. |
| `metadata` | Merges key by key. |

Values in `external_user_details` can be replaced but not cleared, because the API rejects `null` with a `400`. Metadata offers more options: a key that you send overwrites its stored value, an empty string deletes the key, and any key that you omit stays as it is.

This Python call marks the account as suspended and deletes the `trial_cohort` metadata key. The `profile_id` variable holds the stored `uprof_` ID.

```python
client = anthropic.Anthropic()

profile = client.user_profiles.update(
    profile_id,
    external_user_details={"account_status": "suspended"},
    metadata={"trial_cohort": ""},
)

print(profile)
```

After the call, the profile's `name`, `access_type`, and remaining metadata keys hold the same values as before, since the request didn't include them.